A Windows administrator has an HTML audit summary that a script saved as little-endian UTF-16 with a byte-order mark at the start. She wants Claude Code to publish it as an artifact and wonders whether she must convert it beforehand.

She doesn't have to, provided the file decodes. When publishing an artifact, Claude Code decodes the file as UTF-8, or as UTF-16 when it starts with a little-endian UTF-16 byte-order mark. Her summary falls under the second rule.

A week later, a damaged copy of the summary fails to decode. Claude Code refuses the publish before uploading anything, and the message in the Artifact tool result names `UTF-16` where it would otherwise name UTF-8. The instruction in the message stays the same, though: rewrite the file as UTF-8, then publish again.